**Security review memo: what an authorization server route opens in a Claude Enterprise MCP tunnel**

**Request.** The tools team wants members to sign in with OAuth to an MCP server behind our MCP tunnel. Either available method, Tunnel OAuth configuration or split metadata, requires a route, which is a named mapping to an internal address:

```yaml
routes:
  auth: https://sso.example.corp:8443
```

**What gets created.** The route name and the tunnel domain (listed on the tunnel's page in claude.ai) combine into a tunnel hostname, for example `https://auth.abc123.tunnel.anthropic.com`. The URL carries no port. No connector is added for this route, so the review covers the tunnel configuration itself.

**Exposure.** A route isn't limited to the token endpoint. Every path served on the internal host and port becomes available to Claude and to any process that can reach the tunnel's proxy. If `sso.example.corp:8443` serves other pages, they're exposed as well. We ask the team to point the route, if they can, at an address that serves only the OAuth endpoints.

**Address ranges.** The proxy allows the RFC 1918 private ranges by default. Should the authorization server sit outside the allowed ranges, approve only the narrowest range that covers it in `upstream.allowed_ips`. Check the whole list during review: setting it replaces the default, so it also needs the ranges that our other servers use.

**Proxy server certificate.** Confirm which kind is deployed. A wildcard certificate, like the one from the setup component, needs no action because the new hostname falls under it. With any other certificate, the team must renew it with one that also covers the `auth` hostname before applying the change.